Priya maintains a provisioning script that gives her company's Claude sessions access to internal services. When a call fails, the script logs only "400", so she cannot tell a blocked host from a full Bundle.

Her script calls the Claude API's beta Create Bundle Credential endpoint for Claude Tag, `POST /v1/organizations/claude_tag/bundles/{bundle_id}/credentials`, which adds a secret for an outside service to a Bundle. Several different failures share status 400, 403 or 409. The specific cause is in the response body, as the value of `error.details.error_code`, so she should log and branch on that field:

```bash
jq -r '.error.details.error_code' response.json
```

This prints a code such as `credential_host_not_allowed` or `credential_limit_exceeded`. Her script also needs a fallback branch, because the endpoint can return the Claude API's general HTTP errors in addition to its own codes.